**Q: I'm new to Claude Code's history. When did it get keyboard help for filling in paths, and was there a key for letting file edits go through automatically?**

Both arrived in Claude Code 0.2.47, and both used the Tab key. Pressing Tab auto-completed file and folder names. Pressing Shift + Tab toggled auto-accept for file edits, switching it on or off.

Later releases built on each feature. Version 0.2.70 made a single press of ESC immediately interrupt Claude in Auto-accept mode, and version 0.2.75 improved the performance of filename auto-complete.